Auto-join channel patterns are a Claude Tag setting that a Claude organization Owner can configure. With a pattern in place, Claude joins a public Slack channel whose name matches it at the time the channel is created or renamed. A channel-name prefix for on-call goes further: when an Owner adds one, Claude also joins matching public channels that already exist.